To read a Zoom webinar and its setup, an app can call List webinars, Get a webinar and Get webinar's token. People are covered by List webinar registrants, Get a webinar registrant, List registration questions and List panelists. The rest are List a webinar's polls, Get a webinar poll, Get a webinar survey, List webinar templates, Get webinar's session branding, Get webinar tracking sources and Get live stream details. In the partner-built Zoom plugin's classic OAuth scopes reference (knowledge-work-plugins repository), all fourteen sit under both `webinar:read` and `webinar:read:admin`.